**Correcting information after a Claude payment has gone through**

A Claude Pro, Max, or Ultra subscriber on the web might notice, after paying, that an invoice shows a name or detail they would like changed. Asking Anthropic will not produce a corrected copy, because its internal teams are unable to reissue the document or alter what earlier invoices say. The subscriber has no editing option either. A paid invoice is a finalized invoice, and its information stays fixed.